A developer at a music school pointed a Docker Compose MCP tunnel for Claude Enterprise at the wrong tunnel ID. An Owner has given him a setup token for the correct tunnel, and he needs to hand it to the setup component, which issues his server certificate.

Immediately after removing `data/tunnel-domain` on the first host, he runs this from the deployment directory and pastes the token at the prompt:

```bash
(
  printf 'Setup token: '; read -rs API_TOKEN; echo
  export API_TOKEN
  docker compose run --rm -T -e API_TOKEN setup </dev/null
)
```

Setup writes its certificate authority (CA) and the proxy's server certificate to `data/`, keeping a CA that it finds there. The log ends with `init completed successfully`.

On a research preview tunnel (**Beta** badge, **Beta token**, or no **Connect tokens** section in claude.ai), use this only with release 3.0.0 or later.